**I'm piecing together the early history of Claude Code for my team. What did version 0.2.26 do for tool permissions and for reading code changes?**

Claude Code 0.2.26, dated April 2, 2025, addressed both. For permissions, it added a new slash command (a command typed with a leading `/`) for managing tool permissions:

```
/approved-tools
```

For reading code changes, it added a word-level diff display. A diff shows what differs between two versions of code, and a word-level one shows those differences word by word. The stated aim was improved code readability.

Version 0.2.26 also listed a third item, fuzzy matching for slash commands, which had appeared in version 0.2.21 on the same date.